**Q: I assumed that cutting our Claude API agent's costs means accepting a few more wrong answers. Isn't that the normal trade?**

It doesn't have to be. Run a baseline eval, meaning representative tasks with known-good answers, use its pass rate to set a quality bar, and hold that bar while cost per task falls. The Claude Cookbook's cost optimization guide (August 9, 2026) does this with an insurance-claims agent whose baseline, Opus at `effort=high`, scored 10/10 at about $0.29 per task. The savings at stake are real: at a million claims a year, each cent off cost per task is worth about $10K annually. Mislabeled claims cost more than the inference savings, though, so the guide holds near-100% accuracy and aims for a lower cost with all 10 eval cases still correct.